**Glossary: transport and output terms in the Anthropic TypeScript SDK**

These entries cover how `@anthropic-ai/sdk`, the TypeScript and JavaScript library for the Claude API, sends requests and reports on them.

**Global `fetch`.** The function that the SDK relies on when you configure nothing else. By default it has to be defined in the runtime.

**Polyfilling the global.** One of two ways to swap in another implementation. You assign it to the global name:

```typescript
import fetch from "my-fetch";

globalThis.fetch = fetch;
```

**`fetch` client option.** The other way. The replacement goes to the constructor, as in `new Anthropic({ fetch })`.

**`fetchOptions`.** An object of `RequestInit` options for cases where the current `fetch` function is fine and only its settings need to change. You can supply it when you create the client or when you make one request. If both are present, the request-specific options override the client's.

**HTTP verb methods.** `client.get`, `client.post` and their siblings, which reach undocumented endpoints by path. For example, `client.post("/some/path", { body: { some_prop: "foo" }, query: { some_query_arg: "bar" } })` sends a body and a query string. Client settings such as retries remain in force.

**Default logger.** `globalThis.console`. It prints headers and bodies, but on Node.js and Bun nested values come out shortened, so a request's `messages` reads `[Array]`. Log messages are meant for debugging only, and their format can change between releases.

**`logger` client option.** Sends the SDK's log messages to a library of your choice. Most libraries are supported, among them winston, bunyan, pino, signale, consola and @std/log. If yours doesn't work, open an issue.